**`CLAUDE_CODE_MAX_SUBAGENTS_PER_SESSION` (removed)**

`CLAUDE_CODE_MAX_SUBAGENTS_PER_SESSION` was removed in Claude Code v2.1.224 and is now a no-op, meaning that setting it does nothing. It previously capped the total number of subagents Claude could spawn with the Agent tool in one session, with a default of 200. Spawning past that cap failed with `Subagent spawn limit reached`. Two other limits still apply: the concurrent subagent limit (`CLAUDE_CODE_MAX_CONCURRENT_SUBAGENTS`) and the depth limit (`CLAUDE_CODE_MAX_SUBAGENT_SPAWN_DEPTH`).